**I keep seeing "MCP" mentioned. Does the Claude API course explain it, and is it only about servers?**

MCP stands for Model Context Protocol, and the Claude Academy course "Building with the Claude API" gives it a dedicated part titled "Model Context Protocol". There it is presented as the protocol for building modular AI applications. The material is not limited to servers: you implement both MCP servers and MCP clients, with the aim of integrating tools and resources in a standardized way. You also learn to define custom tools and resources and to handle the full integration lifecycle. The course, which expects Python proficiency, is marked as retiring soon.